# Planning memo: how many Claude app integrations for three apps?

A studio has three Swift apps that call Claude through Claude for Foundation Models, the beta package for Apple's Foundation Models framework (OS 27 betas). All three will authenticate with App Attest, Apple's service for proving an app build is genuine. That requires an app integration, a registration in the Claude Console that yields a client ID. The question is whether the apps should share one.

**Sharing is possible.** The Create app integration form, on the App integrations page (`platform.claude.com/keys/app-integrations`), takes a name, a workspace, an Apple Developer Team ID and up to 32 bundle IDs. The client ID (`clid_...`) is on the integration's Overview tab, and the app passes it to `.appAttest(clientID:)`.

**Billing follows the integration.** An integration belongs to a single workspace, which pays for the usage, and the choice can't be changed afterward. Apps that should bill to different workspaces need different integrations. App Attest also doesn't work in a workspace where Anthropic Human Review is turned off, so check that setting first.

**Revocation covers the whole integration.** Revoking is how a compromised or retired app is stopped. It is permanent and applies to every bundle ID in the integration: outstanding tokens are revoked, and devices can't request new ones. Restoring access takes a new integration and an app update carrying its client ID. If all three apps shared one integration, retiring one app this way would cut off the other two.

**Recommendation.** Create one integration per app. The App integrations page lists every workspace in the organization, with a Workspace column and filter, and each row offers Revoke in its More actions menu.